**Giving only some channels GitLab access**

Saving a first GitLab token on the **Claude's connectors** tab enables it in all Claude Tag workspaces and channels, which is more than some admins want. For one workspace or one channel, the admin can connect GitLab from that place's own page. For a chosen set of channels, the connector can be restricted on GitLab's page. For exactly the channels that a bundle covers, GitLab is added under **What's in it** on the bundle's page.